**Complete the verification** is the third step in linking an AWS account or Google Cloud project through Anthropic's Verification Portal, taken by the person who started the link. At this step the portal might ask about the purpose of the account or project. One that serves a platform's end customers should be marked **Customer use**. The choice may be hard to revise, since a later change might require contacting Anthropic support.